# Glossary: four terms for keeping a long Claude session workable

**Context editing.** A feature that clears specific tool results on the client. It is selective, removing particular results rather than condensing everything. It pairs with the memory tool for managing long-running conversations.

**Compaction.** A server-side feature that summarizes older conversation context. It acts automatically when the conversation approaches the context window limit, and it covers the whole conversation. Compared with context editing, it differs in location (server rather than client), in scope (everything rather than chosen tool results) and in method (summarizing rather than clearing). It can also be paired with the memory tool.

**Memory tool.** A client-side tool through which Claude stores files under `/memories` and reads them back later, with the developer's application executing each operation. For a long-running agent, combining it with compaction is worth considering because the two cover different needs. Compaction holds the active context to a small size and asks for no bookkeeping from the client. Memory files hold the information that must outlive a summary. An agent migrating a database schema, for instance, could record in a memory file which tables are finished, so that the list is still available after the conversation has been summarized.

**Recovery mechanism.** The role that memory takes in software projects spanning multiple agent sessions. The condition is deliberate setup: the memory files are planned, not accumulated ad hoc while the work proceeds. With that structure in place, a new session reads what the last one recorded and continues from that state.